The agent manager is a hybrid PM/engineer function dedicated to managing the Claude Code ecosystem. Anthropic's article "How Claude Code works in large codebases," dated May 14, 2026, calls it an emerging role that has appeared in several organizations. Anthropic mentions the role in its discussion of how organizations assign ownership for Claude Code management and adoption.